An `org:admin` access token is a credential for the Admin API, the Claude Platform interface that manages an organization's members, workspaces, invites and API keys. The token must carry the `org:admin` scope, and the client sends it in the `authorization: Bearer` header. For a user to obtain such a token, that user needs the admin role in the organization.